Access Transparency, the Compliance API record of Anthropic personnel's access to your data, begins recording up to 2 hours after it turns on for a platform offering Enterprise Frontier Safeguards (EFS). Access during those hours might get no record. A workspace created with EFS on has Access Transparency on ahead of its first request, yet recording there can still lag by up to 2 hours. The rule covers Claude Platform, Claude Platform on AWS, and Claude Models on Google Cloud (Anthropic managed).